**Reusing Messages parameters in a resumable batch**

When request parameters are copied into a Claude Message Batch with the Resumable Messages beta enabled, any custom server timeout has to be removed first. Batch requests meet only the default timeout, and at that point they might continue running instead of stopping. No special handling is needed if a pause does occur: read the token from the result and send it in a new batch. The field to strip is `server_timeout_minutes` (Java, PHP: `serverTimeoutMinutes`; C#, Go: `ServerTimeoutMinutes`).